**Q: How should I count round trips when estimating latency for an agent with ordinary tool calls?**

Count one per tool call in the sequence. With standard tool use on the Claude API, Claude calls a tool, the result lands in Claude's context, Claude reasons about it, and only then does it call the next tool. Three sequential actions, such as read profile, then look up orders, then check inventory, come to three round trips.

Budget tokens as well as time, since each round trip adds both. If the count gets high, consider programmatic tool calling, in which Claude composes the calls into a script that runs in the code execution container.